Human-level performance on two LAB-bench benchmarks, DbQA and SeqQA, is one of the results Anthropic reports for an agent built by Stanford researchers. The same customer case study also reports state-of-the-art performance on Humanity's Last Exam and on 8 biomedical tasks. Both results belong to Biomni, which uses Claude to automate biomedical workflows.